**`cloud.region`, `service.instance.id`, and `gcp.project_id` for Google Cloud exports**

`cloud.region`, `service.instance.id`, and `gcp.project_id` are the three labels to set under `telemetry.resource_attributes` in `gateway.yaml` when the Claude apps gateway relays telemetry to Google Cloud. Google requires metrics to have a location and an instance. This export path uses Google Cloud credentials and needs Claude Code v2.1.284 or later on the gateway server. The label values below are placeholders.

```yaml
telemetry:
  forward_to:
    - url: https://telemetry.googleapis.com
      auth: { google: {} }
  resource_attributes:
    cloud.region: your-region
    service.instance.id: your-instance
    gcp.project_id: your-project
```